After a zip file move between computers in Claude Desktop (Claude for Government), expect sign-ins, connectors, and folders added to a project or task to be among the things missing. Expect scheduled tasks, uploaded plugins, and saved skills to be present but switched off, and only where your organization permits them. Conversations, their files, and Claude's memory do make the trip. This is the result of answering **Import as my own** when the app asks whether the file is your export.